Hana has been judging her ticket-reply feature by pasting in a few made-up complaints and reading what Claude returns. She can't say whether her one Messages API request is good enough or whether she should build something larger on Claude Platform.

What she needs is an eval: a test with real inputs and a way to grade what comes back. The eval is what tells her when to move from a simpler build to a bigger one. For her support tickets it has three steps:

1. Run the single request on real tickets from last month.
2. Grade each reply against her written definition of a good reply.
3. Read the replies that missed, and look at which kinds of tickets they answered.

If the replies match her definition, she ships. If they miss, she improves the request before she moves up.